A filing whose deadline has already gone by, with no filed date recorded for the current period, starts out as `overdue` in a new compliance tracker. One that falls due within 90 days and likewise lacks a `last_filed` date for the period starts as `due_soon`. When `last_filed` sits inside the current filing period, the status is `current`. A missing `formation_date`, or a state absent from the reference table, yields `unknown`. These four initial-status rules come from the entity-compliance skill of the corporate-legal plugin in `anthropics/claude-for-legal`.